**Keeping API conventions away from unrelated work**

Priya maintains a TypeScript service whose project instructions include a block about validating endpoint input. That block is in Claude's context even when she only wants a stylesheet tidied, and she has taken to deleting it by hand before front-end sessions.

Claude Code handles this with path-scoped rules. A rule is a markdown file of instructions stored in `.claude/rules/`. Putting YAML frontmatter between `---` markers at the top of the file, with a `paths` field that lists glob patterns, makes the rule conditional: it applies only while Claude works with files that match. Priya moves the block into its own rule file:

```markdown
---
paths:
  - "src/api/**/*.ts"
---

# API Development Rules

- All API endpoints must include input validation
- Use the standard error response format
```

The instructions now apply to `.ts` files under `src/api/` and stay out of her styling work.